**Worked example: Claude.ai connects to an MCP server that has no PRM**

Take a Model Context Protocol (MCP) server at `https://mcp.example.com/v1/mcp`. It requires OAuth authentication but does not implement Protected Resource Metadata (PRM), the mechanism by which a server tells the client which authorization server to use. A draft deprecation announcement in Anthropic's anthropics/claude-ai-mcp repository uses this address to show how Claude.ai behaves under a change effective January 8, 2026.

**Root-based discovery.** Without PRM, Claude.ai looks for authorization server metadata at the root address only:

```
https://mcp.example.com/.well-known/oauth-authorization-server
```

**The address no longer tried.** Before the change, a failed PRM discovery led Claude.ai to append the MCP server's path, here `/v1/mcp`, to `/.well-known/oauth-authorization-server`. This path-aware request is no longer attempted:

```
https://mcp.example.com/.well-known/oauth-authorization-server/v1/mcp
```

**Default endpoints.** Should root-based discovery fail as well, the client falls back to the default endpoint conventions of the 2025-03-26 MCP authorization specification:

- Authorization: `https://mcp.example.com/authorize`
- Token: `https://mcp.example.com/token`
- Registration: `https://mcp.example.com/register`

These defaults are relative to the server's origin, `https://mcp.example.com`, so the `/v1/mcp` path does not appear in any of the three. In this example, then, the server's own path plays no part in either the metadata address or the default endpoints.